On the **Risk detection** page of self-hosted Claude Managed Agents, administrators find a cost figure for the last completed check. A check is a run of risk detection, the feature that reviews agent sessions by calling Claude Haiku 5.5. The figure refers to one check, the most recent one to finish. Billing for the model calls themselves comes from the server's inference provider.